Choosing spending caps for a scheduled review agent works best from observed runs. With the Claude Cookbook's scheduled repository reviewer (Claude Agent SDK, Python), let the job complete several cycles, see how much each one reports, and set `FIRST_RUN_BUDGET_USD` and `FOLLOW_UP_BUDGET_USD` to suit. Keep in mind that the amount reported is estimated on the client and does not come from billing records. It appears in the run's summary line as `cost_usd`.